**Where to find a design for creating Zoom meetings at high volume**

A developer who has to create Zoom meetings in large numbers, and who needs event processing that stays resilient, is pointed to one particular design by the partner-built Zoom plugin for Claude. That design is written up under the heading "Distributed Meeting Creation and Event Processing with Fallbacks". Within the plugin's directory in anthropics/knowledge-work-plugins on GitHub, the document sits at `skills/general/references/distributed-meeting-fallback-architecture.md`, and it recommends its architecture for exactly this high-volume case.